**Q: I'm new to Claude Enterprise MCP tunnels. After putting a forward proxy in front of ours, how can I tell that Anthropic actually let the tunnel in?**

Look in the tunnel client's log for the phrase `relay authenticated`. The tunnel client is the stack component that connects to Anthropic, and that line shows Anthropic accepted its connect token. The check applies to both Helm and Docker Compose installs. On Docker Compose, for example, run this in the deployment directory:

```bash
docker compose logs tunnel-client | grep -E "relay authenticated|at capacity"
```

Keep in mind that a client connecting directly to Anthropic passes this check too. To confirm that traffic uses the forward proxy, run the tunnel client's `doctor` command.